Enumerating what a Claude Tag bundle contains gives a cursor-paginated result in the Anthropic Python SDK. Credentials arrive as `SyncPageCursor[BetaClaudeTagBundleCredential]`, domains as `SyncPageCursor[BetaClaudeTagBundleDomain]` and targets as `SyncPageCursor[BetaClaudeTagBundleTarget]`. Behind each is a GET on the path for the whole collection, for instance /v1/organizations/claude_tag/bundles/{bundle_id}/domains. The beta method responsible is `list(bundle_id, **params)`, available on `credentials`, `domains` and `targets` under `client.beta.organization.claude_tag.bundles`.

```python
# client: SDK client; params: request parameters
page = client.beta.organization.claude_tag.bundles.domains.list(
    bundle_id, **params
)  # SyncPageCursor[BetaClaudeTagBundleDomain]
```